# Decision Guide: Widening, Forking or Parallelizing Work in Claude Code

Several Claude Code features sound alike because each takes work beyond a single conversation in a single folder. They answer different needs.

**The task touches another repository today.** Use the `--add-dir` flag, or type `/add-dir` in a session. Claude receives access and permissions for the extra folder.

**The team needs that other repository all the time.** Put `"additionalDirectories"` in the team's `settings.json`. The listed folders are then always included, and the flag does not have to be repeated at each launch.

**You want to try a second direction from a session that already exists.** Fork it, which means branching off the existing session. From inside the session, run `/branch`. From the command line, resume it with the fork flag:

```
claude --resume <session-id> --fork-session
```

**You want several streams of work running side by side.** The main tools for parallel work are `claude --worktree`, `/batch` and `isolation: worktree`. The Claude Code team calls running 3–5 sessions in parallel, each in its own git worktree, the biggest productivity unlock, and worktree support is built in.

**You are not ready to build yet.** The key planning tools are Shift+Tab, `/effort max` and `claude --name`.

| Need | Choose |
| --- | --- |
| Extra folder, as needed | `--add-dir` or `/add-dir` |
| Extra folder, always | `"additionalDirectories"` |
| Branch of an existing session | `/branch` or `--fork-session` |
| Parallel work | `claude --worktree`, `/batch`, `isolation: worktree` |
| Planning | Shift+Tab, `/effort max`, `claude --name` |